Rafael, a recruiter, is back from parental leave and faces weeks of threads in the Slack channel he shares with Claude Tag (Claude in Slack). He had paused its scheduled posts before leaving. Reading from the top would take the morning and still wouldn't tell him what is urgent.

One message in that channel restarts the schedule and asks for a ranked catch-up:

```text
@Claude I'm back. Turn this channel's scheduled posts back on, and post one list of what needs me first, in priority order, built from what happened here while I was away.
```

Claude replies with a single list of everything that happened in the channel during his absence, sorted so the items needing his attention come first. The list is built from activity in this channel.